**When your own WebFetch rule does nothing in Claude Code**

You add a WebFetch rule to your settings file, and Claude Code behaves as if it weren't there. One cause is an organization policy under which rules from your own settings file are disregarded for `WebFetch` calls. The fix is to ask your administrator to put the rule in managed settings, which is also how a WebFetch rule gets applied across an organization. The setting behind this behavior is `allowManagedPermissionRulesOnly`.